**Checklist: five breaking changes in Claude for Government, releases 2026.11.12.1 to 2026.11.19.1**

Each item names a change that the release marked as breaking and the check it calls for.

- [ ] **Claude Code command-line tool (2026.11.12.1).** The gateway's minimum accepted version became 2.1.308. Find members below it, because they can't send messages until they update. Sessions signed in through Claude Desktop are the exception.

- [ ] **Directory sync, or SCIM (2026.11.12.1).** The `/Users` and `/Groups` lists were capped at 1,000 records per request, and omitting `count` doesn't lift the cap. Confirm that no client treats one response as the full list. In a related change not marked as breaking, `/Users` responses stopped including `groups`, with no effect on group membership or group mappings.

- [ ] **Code tab in Claude Desktop (2026.11.17.1).** The tab began to need version 3.1623.4 or later. Members on older versions see **This version of Claude Desktop is too old for the Code tab** until they update, while Chat and Cowork continue to work.

- [ ] **Compliance API ordering (2026.11.19.1).** The `order` parameter, previously ignored, started to take effect. Search your scripts for it. Only `asc` and `desc` are valid, and other values get a `400`. Under `order=asc` the oldest events come first and `after_id` moves toward newer ones.

- [ ] **Undocumented admin routes (2026.11.19.1).** A few were removed. The Admin Console and the documented APIs work as before. When a script that calls an undocumented route stops working, the contact is your Anthropic representative.